The Claude API error "The block is bound to a different conversation" is a 400 `invalid_request_error`. It means that a thinking block you sent back in a request failed the prefix check. To find the cause, look at three parts of the failing request: `system`, `tools`, and the messages that come before the block. Compare each one with what you sent in the request where the model produced that thinking block.